A vague Zoom Video SDK complaint can be classified by what the user actually experiences. Joining may fail. Video may not render, or the self-view may be black. Audio may not start, or its route may change. Screen sharing may have issues. Finally, the session may suffer from poor performance, latency or freezing. The Zoom plugin for Claude calls these five categories symptom buckets in its reference "Video SDK Triage Intake (What to Ask First)".